An endpoint engineer at an architecture studio maintains two Claude Desktop profiles in his MDM, one for designers and one for finance staff. He is moving to the Enterprise Admin Console and assumes that anything he doesn't re-enter will carry over from the old profiles.

That assumption is wrong. The console's configuration replaces the managed profile's, so every setting the studio relies on has to be set in the console.

The first migration step handles most of this. He imports his current configuration file with **Import configuration…** under **Organization settings > Desktop 3P > Connection**. Settings that differ between groups, such as the ones that separate designers from finance staff, go in permission policies. He then compares the console against his old profiles and sets anything the studio depends on that is still missing.